A luxury escape points to five Accor brands: Sofitel, Fairmont, Raffles, Orient Express and Banyan Tree. A lifestyle experience points to four, namely Mama Shelter, JO&JOE, Tribe and 25hours. Novotel and Mercure are matched with a comfortable stay, while a practical city break goes with ibis or ibis Styles. This grouping by type of stay appears in the Claude marketplace listing of ALL Accor, the plugin used to search and book Accor hotels with Claude.